**Who can control settings and access on a Claude Security Project**

Some teammates need to do more than work through reported vulnerabilities: they have to change how a Project is set up and decide who else gets in. In Claude Security, the beta code scanning feature for Claude Enterprise accounts, a Project is a group of up to eight repositories that serves as the unit of access control and billing. Managing findings, settings, and access together belongs to the role named Full, which you assign by clicking Share in the Project.